Regenerating a whole answer after a dropped connection is avoidable on Claude 4.6 and later models. The client shows the model what it had already written and asks for the rest. Both parts travel in a user message inside a fresh Messages API request, called the continuation request, with wording along these lines:

```text
Your previous response was interrupted and ended with [previous_response]. Continue from where you left off.
```

The bracketed part stands for the content saved from the broken stream. If the original request used strict tools or structured outputs, skip this technique, throw the fragment away and re-send.